**Three client companies, one backend, each with proprietary Agent Skills. What layout is recommended so client A can never load client B's?**

Give each client a separate workspace. On the Claude Skills API the workspace is the isolation boundary for custom Skills, so one workspace per tenant gives that tenant hard isolation from all the others. Use keys scoped to the matching workspace.

Check your platform first. On Claude Platform on AWS and on Claude Models on Google Cloud (Anthropic managed), the cloud provider's IAM controls who reaches a workspace. AWS policies can name a workspace, while a Google Cloud IAM role covers every workspace in the project. Review those cloud access rules before you depend on workspaces to separate clients.